`claude-code/settings/`, a directory of the GitHub repository anthropics/claude-code-playground, is organized as one folder per example. Every folder holds a single example of a Claude Code `settings.json` file or fragment, together with a README. That README is based on `_template/README.md`, the repository's template, and its job is to explain the choices that the example makes.